A documentary researcher recorded an interview over Zoom and now wants the content of that recording, having already located the right one. Her technical producer is checking what the call needs.

With the partner-built Zoom plugin for Claude, found in Anthropic's knowledge-work-plugins repository, the relevant tool is `get_recording_resource`. It lives on Zoom's hosted MCP server, which lets AI agents retrieve meeting and recording data. The plugin's `zoom-mcp` skill marks only `meetingId` as required, so the simplest call is this:

```text
get_recording_resource  meetingId: "MEETING_UUID_OR_RECORDING_ID"
```

The tool also accepts `types`, `clip_num`, `play_time`, `raw_passcode` and `encode_passcode`; fuller parameter and output guidance is in the skill's `references/tools.md`. The producer must make sure the token carries the OAuth scope `cloud_recording:read:content`, the permission for reading recording content. It is a different scope from the one used to list a user's recordings.